**Q: Why does Launch Radar split the work across several agents? The tickets come from our own product managers, so what is it protecting against?**

Launch Radar, a Managed Agent template in anthropics/claude-for-legal, treats tracker tickets as untrusted input. A product manager can put arbitrary text in a title, description or comment, and an attacker can file a ticket. The triage routes a launch on the ticket's content, but it does not vouch for the ticket. For that reason the template uses three-tier isolation. The first tier is `tracker-reader`, which touches the untrusted tracker content. The second tier holds `risk-classifier` and the orchestrator, and the third is `memo-writer`, which holds Write access. Neither of those later tiers touches untrusted tracker content.